An overall marketing report, one of the report types in the `performance-report` skill of Anthropic's Marketing plugin, is a cross-channel summary done weekly, monthly or quarterly. The skill lists five items for it: total leads generated, marketing qualified leads (MQLs), pipeline contribution, customer acquisition cost (CAC), and a channel-by-channel summary.